**My understanding is that Claude's Bio Research plugin handles single-cell data, including fixing batch effects. Do I have that right?**

Yes. The Bio Research plugin for Claude includes single-cell analysis among its deep analysis workflows, and the listing names two capabilities. The first is automated quality control on single-cell RNA-seq data, which is RNA sequencing measured cell by cell. The second is the use of scvi-tools for two tasks: batch correction, which addresses the batch effects you mention, and cell type annotation, which labels cells by type. Single-cell analysis also appears in the plugin's list of common workflows, alongside literature review, sequencing pipelines, drug discovery research and clinical trial design.